With a supplier call in an hour, the owner of a toy shop types a plain request to Claude: she needs a sales brief so she knows which products to talk about. She has no time to be sent through menus or pointed to a different tool.

Anthropic's Small Business plugin includes a router that picks a skill from a plain-English description, but the content-strategy skill has its own instruction for a direct request like hers. Under the heading "Direct invocation" it says: "If the owner asks for a sales brief, run this and return the brief. Don't route them anywhere else." Claude is therefore told to run the skill and hand back the brief itself. That brief is the skill's strategic output, covering what to push, what to offer and what to hold.